**Questions and answers: consent and visibility for personal connectors in Slack (Claude Tag)**

Personal connectors are tools, such as a calendar, on your own claude.ai account.

**Can other people in the channel see Claude's permission prompt?**
No. The first time a task calls for one of your connectors, the prompt appears in the thread for you alone. Its choices are **Allow**, **Allow with review** and **Don't allow**.

**Whose permissions and name does the work carry?**
Yours. Claude asks before starting, stays within what your account can reach, and records its actions under your name.

**What does a reviewed request look like?**
With Google Calendar connected, you post `@Claude find a free 30-minute slot on my calendar Thursday afternoon` and choose **Allow with review**. Claude reads your calendar with your access and shows you a slot, which goes to the thread after you approve it.

**Must I answer the prompt for every task?**
No. Select **Use this choice for future requests** before choosing **Allow** or **Allow with review**, and the choice is saved for every channel. Tasks you @-mention Claude for then start without the prompt.

**Do direct messages work the same way?**
A group DM requires your permission, and only your own requests use your connectors. In a one-to-one DM they apply on their own, since the conversation runs on your claude.ai account.

**Can an admin manage what gets held for review?**
On Team and Enterprise plans, yes. The controls are on the **Personal connectors** tab under **Claude's access** at `claude.ai/admin-settings/claude-tag`.